`anthropic-storage-<RoleDigest>` is the required CloudFormation stack name for customer-owned storage on Amazon S3 in Enterprise Frontier Safeguards (beta). `RoleDigest` is a 20-character value that's already in the deploy command supplied by the Claude Console's **Connect storage** dialog. Run that command as shown, because the template refuses any other stack name. A successful deploy prints this text and your stack's name:

```text
Successfully created/updated stack
```